**Q: Am I right that Crunched can pull in data from outside the spreadsheet, like a PDF?**

You are. Crunched, an AI Excel analyst built on Claude, gathers data from PDFs, images, web sources, third-party financial data providers and customer-specific databases. Anthropic's case study on Crunched describes two uses. A private equity associate can upload an information memorandum and build an LBO (leveraged buyout) model with granular drivers and assumptions tailored to that specific case. A consultant reviewing a business model can have Crunched scan all of its assumptions and assess whether they are optimistic, realistic or pessimistic, with rationales and verifiable links to sources.